Calling Falcon platform APIs correctly from serverless functions with CrowdStrike's gofalcon and FalconPy SDKs is one concern that cuts across Falcon Foundry development. Others are troubleshooting deploy and manifest errors systematically, and applying security patterns for input validation and OAuth scope hardening. Claude gets coverage of all these topics from the CrowdStrike Falcon Foundry plugin.